The child thread limit in Claude Managed Agents (beta) is 25: one session can hold that many child threads at once, each being the separate event stream in which a delegated agent works. The limit settles a design choice. A roster (`subagents.predefined_agents`) facing more pieces than those 25 threads can hold would have to work through them in batches, so a task of that size always calls for a dynamic workflow run, a background program that runs many agents in phases.